**"HIPAA readiness" shows up in the Claude Managed Agents prerequisites. So an admin has to switch it on before we launch any sandbox?**

You have it backwards. The prerequisite is an organization *without* HIPAA readiness enabled. It applies to both sandbox types in the Claude Managed Agents beta: the Anthropic-managed cloud sandbox and the self-hosted sandbox on your own infrastructure. An organization with the setting enabled does not meet the requirements for either one.

With HIPAA readiness off, no beta application is needed. Two other things are: credentials for the Claude API or for a cloud platform that offers Managed Agents, and a beta header on each request to a Managed Agents endpoint (`anthropic-beta: managed-agents-2026-04-01` in raw HTTP, added automatically by the SDK and the `ant` CLI).